**`list[base.Message]` as a prompt's return type**

`list[base.Message]` is what a prompt function returns in a Python Model Context Protocol (MCP) server. The messages in the list can be sent directly to Claude. Because the return value is a list, a prompt can be complex and contain multiple user and assistant messages if that is needed.

```python
def format_document(
    doc_id: str = Field(description="Id of the document to format")
) -> list[base.Message]:
    # Return a list of messages
```